**Q: What's `reach` on a Plugin object? I got `remote` back from the Claude Enterprise Plugins API and have no idea what it measures.**

`reach` classifies how far the Plugin's served version, the one claude.ai serves to members, reaches. It takes one of three values, or `null` when the version is not classified.

- `remote`: the version declares an MCP server, a CLI, or something that counts as one. That is what your result means.
- `privileged`: the version is not `remote` but has things such as a hook, settings, pre-approved tools, or a shell command marked with `!` in a skill or command.
- `contained`: the version is neither `remote` nor `privileged`.

A `null` is not the same as `contained`. It says only that no classification exists for that version.